# Design note: templates, instances and who sees each

The Actions Specification (v2) of the Claude Agent SDK email-agent demo splits one-click chat operations into templates (user-specific patterns with handler functions) and instances (templates that the agent has filled with parameters).

**Templates reach two audiences.** The agent learns about them through its system prompt, which gains an "Action Capabilities" part. That part holds a dynamically loaded list of the available templates, the format for creating actions and guidelines for using them. The client learns about them over WebSocket: on connection, the server sends `{ type: "action_templates", templates: ActionTemplate[] }`.

**An instance points to its template and carries its own values.** The TypeScript example shows eight fields:

```typescript
{
  instanceId: "act_" + generateId(),
  templateId: "send_payment_reminder_acme",
  label: "Send payment reminder to ACME Corp for Invoice #2024-001",
  description: "Invoice #2024-001 ($5,000) is 15 days past due",
  params: {
    invoiceNumber: "INV-2024-001",
    amount: "$5,000",
    dueDate: "December 15, 2024",
    daysPastDue: 15
  },
  style: "primary",
  sessionId: currentSessionId,
  createdAt: new Date().toISOString()
}
```

The `templateId` names the template, `params` holds the values, `sessionId` ties the instance to the current session and `createdAt` records an ISO timestamp.

**The button hands back only an ID.** `ActionButton`, in `client/components/ActionButton.tsx`, accepts these props:

```typescript
interface ActionButtonProps {
  action: ActionInstance;
  onExecute: (instanceId: string) => void;
  loading?: boolean;
}
```

It receives the whole instance through `action`, yet a click calls `onExecute(action.instanceId)` with nothing else. The `loading` flag may be omitted, since the `?` marks it optional.